**Four requirements of programmatic access**

Programmatic access for MCP tunnels (research preview on Claude Platform) lets the tunnel stack in your network mint short-lived API tokens from your identity provider. It relies on Workload Identity Federation and is configured while you create the tunnel. It requires:

- permission to manage federation rules
- a registered OIDC issuer
- a federation rule with the `workspace:manage_tunnels` scope
- the rule's service account added to the tunnel's workspace